Keeping one case's files apart from another's is handled by a firm rule: no reading of another matter's files unless `Cross-matter context` is `on`. Outputs go to the case's own folder, `~/.claude/plugins/config/claude-for-legal/litigation-legal/matters/<matter-slug>/`, where the slug identifies the matter, and case-specific context comes from its `matter.md`. If workspaces are enabled, which is the default, and no matter is active, the user is asked to run `/litigation-legal:matter-workspace switch <slug>` or to say `practice-level`. The privilege-log-review skill sets these rules for matter workspaces in Anthropic's claude-for-legal litigation-legal plugin.